# Pre-flight checklist: resuming a deferred Claude Code session

A deferred session is one in which a `PreToolUse` hook returned `permissionDecision: "defer"`, leaving a tool call pending until the calling process resumes it. Run through these checks before resuming.

**Is the session still on disk?** Waiting does not expire the call itself, since deferral has no timeout and no retry limit. The session, however, lasts only until the `cleanupPeriodDays` retention sweep removes it, which happens after 30 days by default.

**Is the hook an Agent SDK callback hook?** If so, call `query()` with the session ID and no new prompt, passing the hooks and `canUseTool` callback from the first run. In TypeScript, an empty async generator serves as the prompt:

```typescript
import { query } from "@anthropic-ai/claude-agent-sdk";

async function* noPrompt() {}

for await (const message of query({
  prompt: noPrompt(),
  options: { resume: sessionId, hooks, canUseTool }
})) {
  console.log(message);
}
```

**Was the session in plan mode?** Add `--permission-prompt-tool` next to `--resume`, which lets Claude Code present the plan for approval.

**Did the original run use another permission mode?** Repeat the flag. When you resume with `-p`, Claude Code doesn't restore any other stored mode and begins in the one a new `claude -p` run would get. Pass `--permission-mode` or `--dangerously-skip-permissions` again if the deferred session used one.

**Are the versions recent enough?**

| Capability | Minimum version |
| :- | :- |
| Resume with an SDK callback hook, TypeScript | TypeScript SDK v0.3.339 |
| Resume with an SDK callback hook, Python | Python SDK v0.2.191 |
| Resume a deferred session in plan mode | Claude Code v2.1.246 |